To check that a Claude Science result can be reproduced by someone other than its author, a pilot team passes the provenance bundle of a week-one artifact to a different scientist in week four. The check succeeds if that person can re-run the artifact cold. Anthropic presents this as a measure specific to Claude Science, and its adoption roadmap tracks it under the name cold-reproduce rate.